The tracking watchdog is a background agent included in the Product Tracking Skills plugin from the Claude plugin marketplace. It monitors a project's commits and automatically flags gaps in telemetry coverage, meaning parts of the product that tracking does not cover. The plugin's listing gives its purpose as keeping analytics in sync with the product.